**Where review happens when prompts are not code**

With prompts on the server there is no code diff to approve, and `agents.update` in Managed Agents has no built-in approval workflow. Review still has a place. Let people create v2, v3 or v10 freely as exploration, and require approval only for the config change that tells production which version to use. Reviewers then approve a version number. The item under change control is the pinned version number, also called the production pin.